Pointing a domain you already own at a new website takes one setting, changed where the domain was purchased. Claude tells the user what that setting is and checks when the site has gone live on the domain. People who have no domain yet can ask Claude whether a name is available and its yearly cost, although no purchase takes place in the chat. Both abilities come from the WeInc connector in the Claude marketplace.